**When the "several Claude workspaces" refusal is posted**

Claude Tag's refusal "This channel is shared among several Claude workspaces, so Claude cannot respond here." doesn't follow every message in the Slack channel. Claude posts it in two situations only: someone mentions Claude directly, or someone addresses Claude in a thread it already joined. Any other message in that channel, which is shared across Enterprise Grid workspaces not confirmed to be under one Claude organization, receives no reply at all.